A financial modeler complains that Claude's edits to his Excel workbook hit errors many times a day. The engineer who watches the company's telemetry finds only a couple of matching log entries and doubts the report.

Both can be right. In Claude for M365, Claude writes scripts for the `execute_office_js` tool, and the add-in reports only a fraction of some script failures to a custom OpenTelemetry collector. If a script throws an error, or Office rejects one of its calls, a diagnostic log record goes out for about one in a hundred of those failures. Two other cases are reported in full: a script that times out sends a record each time, and so does a script that the add-in refuses to run. A small number of thrown-error records can therefore stand for many more real failures, while timeouts and refusals are not thinned out that way.